**Briefing for attorneys reviewing `/worker-classification` output**

This briefing concerns the worker-classification skill in the employment-legal plugin of Anthropic's claude-for-legal repository, and what a reviewing lawyer can expect to see in its drafts.

**The header and the background.** Output opens with a work-product header drawn from the `## Outputs` section of `~/.claude/plugins/config/claude-for-legal/employment-legal/CLAUDE.md`, and the header varies with the user's role. Claude is told to read the same file for the jurisdictional footprint, the escalation table, any classification history or prior settlements, and any house classification policy.

**House policy against researched law.** Where the file records the company's own classification policy, the skill has Claude apply it first. Any tension between that policy and the legal test found through research is to be flagged.

**Citation tags.** Each test, statute, regulation or case is labeled with where it came from. Material retrieved through a legal research connector is marked `[Westlaw]`, `[CourtListener]` or with the MCP tool name. Citations the attorney supplied are marked `[user provided]`. The labels `[web search — verify]` and `[model knowledge — verify]` mark web results and citations recalled from training data. The skill says that `verify` citations carry higher fabrication risk, so they should be checked first. The tags are never to be stripped or collapsed.

**A pause for a decision.** Under the skill's "no silent supplement" rule, a query to the configured research tool that yields few or no results for a jurisdiction and purpose ends in a report of what was found. Claude does not turn to web search or model knowledge unasked. It offers to broaden the query, try another research tool, search the web with tagged results, or flag the matter as unverified and stop. Accepting lower-confidence sources is the lawyer's decision.